Who accepts the terms for Enterprise Frontier Safeguards (EFS), and where? On Claude Models on Google Cloud (Anthropic managed) and Claude Platform on AWS, it's an admin's job, and it comes before the rest of setup. Each platform has its own acceptance steps, which the admin follows after clicking **Open Verification Portal**. That control is found in the Claude Console at platform.claude.com/settings/grants, the page called Grants or Programs.